Splitting noisy, cross-app desktop activity into stable patterns was the hardest step in going from desktop traces to specs for Claude-powered agents, according to one company's Code with Claude session description. The difficulty kept coming back across six months of enterprise AI work in Japan, and the description called it the one wall the company kept hitting. That company was Tsukumo Labs, whose method starts from opt-in desktop traces and ends in reviewed specs that run as agents.